Three problems led the findings for one support-desk agent targeting Claude Opus 5. Its request code set `budget_tokens`, which gets a 400 on that model. Its prompt contradicted itself, asking both to confirm before every refund and to process every eligible refund immediately. It also steered reasoning with `<scratchpad>` and "reason step by step," text whose job now belongs to a request parameter. Claude Code's `/claude-api prompt-audit` command surfaced all three, because it covers code as well as wording.